Climbing gyms subscribe to a route-setting planner built on Claude. The vendor has Anthropic's approval to pass the added safeguards along to those gyms, and it keeps one organization for gym traffic and another for its own engineers. A new hire can't tell which workspaces log Anthropic staff access, or whether both organizations behave alike.

The logging is Access Transparency, which records Anthropic personnel access to the data it covers and can't be turned off once on. For a company that offers Enterprise Frontier Safeguards (EFS, in beta) to its customers, different Access Transparency rules apply only in the organization that carries the customers' traffic. The engineers' organization on Claude Platform follows the usual pattern: one workspace at a time, when EFS is turned on, a customer-managed key is attached, or Anthropic Human Review is turned off.

The Anthropic account team can say which organizations and workspaces have Access Transparency.